A tool result often affects what an agent should do next, so it is useful for reasoning to happen in the middle of a sequence of calls. The Claude API supports this: thinking, Claude's reasoning ahead of an answer, can be combined with tool use so that it takes place between one tool call and the following one. Thinking supplies no facts that Claude lacks, but it helps most on step-dependent work of this kind. Anthropic shows how to build such an agent in "Build an agent that thinks across tool calls".